**Q: Here's something I've wondered about. If a subagent in Claude Code returns text that looks like an instruction, could the main agent take it for the session's real instructions?**

Claude Code 2.1.277 (September 18, 2026) changed how those results are delivered to address this. A subagent is an agent that hands its result back to the main agent. Since that release, the result reaches the main agent under a header marking it as subagent output, and the result itself is indented.

The purpose of the header and indentation is that text in a subagent's result cannot pass as the session's own instructions. It arrives labeled as something a subagent produced.